`open_runs: set[str]` is the bookkeeping structure in a Python client that follows dynamic workflow runs in Claude Managed Agents (beta). An ID enters on `workflow_run.created` and leaves on `workflow_run.status_ended`; between those events the run counts as open, and `workflow_run_id` matches the pair.

```python
open_runs: set[str] = set()
# in the loop over the session's event stream:
match event.type:
    case "workflow_run.created":
        open_runs.add(event.workflow_run_id)
    case "workflow_run.status_ended":
        open_runs.discard(event.workflow_run_id)
```

Because it stores IDs, the set handles several runs, including a new one that the agent starts in the turn it takes after an earlier run ends.